**Q: I'm building a web app that runs inside a Zoom meeting. How do I find out which meeting it is and who's using the app?**

The zoom-apps-sdk skill, part of the partner-built Zoom plugin in Anthropic's anthropics/knowledge-work-plugins repository, lists four Zoom Apps SDK methods for reading context. `getMeetingContext()` returns the meeting ID, topic and status. `getUserContext()` gives you the user's name, role and participant ID. `getMeetingParticipants()` lists the participants. `getRunningContext()` returns the current running context, meaning the Zoom surface where the app is running, such as `inMeeting` for the meeting sidebar or `inMainClient` for the main client panel. Meeting context APIs aren't available in the main client. Each method you call has to be listed as a capability in `config()` first.